"It might come in handy someday" is the argument a beekeepers' cooperative hears for letting its all-round Claude helper go online. The helper has no fixed task: members ask it to sort harvest files one day and draft a rota the next.

In Claude Managed Agents, internet access in the agent toolset comes from two tools, `web_fetch` and `web_search`. A general-purpose or open-ended agent such as this one keeps both disabled. Setting `enabled` to true on either is justified only when the job as described needs the web, and a possible future use does not count. With PHP SDK 1.0.0 or later, the toolset passed to `$client->beta->agents->create()` carries:

```php
configs: [
    BetaManagedAgentsWebFetchToolConfigParams::with(enabled: false),
    BetaManagedAgentsWebSearchToolConfigParams::with(enabled: false),
],
```

The developer should also tell the cooperative how to switch the web on: set `enabled` to true on the tool that a defined job requires.